The to-do list for a karaoke app's new lyric-trivia feature is mostly plumbing: set headers, define request and response types, retry failures, show text as it arrives, and cut off calls that hang. Very little of it concerns trivia.

Anthropic's official client SDKs for the Claude API already cover those items. They manage headers automatically, namely authentication, `anthropic-version` and `content-type`. Request and response handling is type-safe. Retry logic and error handling are built in, streaming is supported, and the SDKs take care of request timeouts and connection management.

The team can adopt an official SDK and cross the plumbing off the list. One header stays their responsibility in a particular case: if they authenticate with a Developer API key scoped to the organization, they pass `anthropic-workspace-id`, the ID of the workspace the request runs in, themselves.